**`Effect`, `Action` and `Resource` in the limited CMEK statement**

`Effect`, `Action` and `Resource` define the permission in the workspace-limited `AllowAnthropicCMEKCrypto` statement of an AWS KMS key policy for Anthropic CMEK (customer-managed encryption key):

```json
"Effect": "Allow",
"Action": ["kms:Encrypt", "kms:Decrypt"],
"Resource": "*"
```

The effect is an allow, the actions are encrypt and decrypt, and the resource is the wildcard. The statement's `Condition` narrows this grant using the Anthropic organization ID and the compartment IDs of the workspaces that use the key.